A developer at a small logistics firm comes back from the holidays to a ticket: staff can no longer sign in to the company's shipment tool from Claude.ai, although nobody changed the server. She wants to know whether something changed on Anthropic's side, and when.

A draft deprecation announcement in Anthropic's anthropics/claude-ai-mcp GitHub repository, the hub for MCP (Model Context Protocol) integration in Claude.ai, describes a change with an effective date of January 8, 2026. It states that Claude.ai no longer attempts path-aware authorization server metadata (`auth_server_metadata`) discovery for MCP servers that do not implement Protected Resource Metadata (PRM). Path-aware means that the server's path is added to the well-known URL, as in `/.well-known/oauth-authorization-server/v1/mcp`. If her server never implemented PRM and depended on that lookup, the date is a likely match for her failure, and the announcement's remedy is to implement PRM.